Vault credentials of type `mcp_oauth` store the tokens for Model Context Protocol (MCP) servers that authenticate with OAuth. On self-hosted Claude Managed Agents, accepting one depends on encrypted storage: the server needs either an encryption key or a secret manager, and it refuses the credential if both are absent. An install done with Kubernetes or with Docker Compose meets this condition from the start, because both of those installs set the encryption key.